Once Claude Tag is turned on in a channel shared with another company through Slack Connect, its posts are readable by both companies, since the whole channel sees them. The other company's people can also get answers themselves, unless an Enterprise organization has turned on **Restrict to roles with Claude Tag access**. They have two ways in: a reply within a thread that Claude already takes part in, or a message that mentions `@Claude`.